A data engineer named Tomasz wants only the first reply message from Claude and nothing after it. His instinct is to jump out of the loop with `break` the moment that message shows up.

With `ClaudeSDKClient` in the Python Agent SDK, that shortcut is one to avoid. Using `break` to exit early while iterating over messages, for example from `receive_response()`, can cause asyncio cleanup issues. The iteration should complete naturally. When only one item matters, a flag records that it has been found while the loop continues:

```python
import asyncio
from claude_agent_sdk import ClaudeSDKClient, AssistantMessage


async def main():
    async with ClaudeSDKClient() as client:
        await client.query("Name three sorting algorithms")
        found = False
        async for message in client.receive_response():
            if not found and isinstance(message, AssistantMessage):
                print(message)
                found = True


asyncio.run(main())
```

The loop still ends without intervention, because `receive_response()` stops after the `ResultMessage` that closes the response.